**Q: Hi! I often have a page open in Chrome where I'm already logged in, and I'd love for Claude to just help me right there instead of starting over somewhere else. Which Cowork option does that?**

You want Claude in Chrome. With it, Claude works inside your own Chrome browser, on the page you already have open and with the accounts you're already signed in to. It depends on the Claude in Chrome extension, which has to be installed in your browser or deployed to it. The other Claude Cowork option, the browser built into the Claude Desktop app, is separate from your Chrome and doesn't see your logins unless you import them.